**Speaker notes: a five-minute talk on single sign-on for Claude in Amazon Bedrock**

*Minute 1: name the product.* Claude in Amazon Bedrock serves the Messages API on the `bedrock-mantle` endpoint. The infrastructure is managed by AWS, and authentication, billing and security boundaries are AWS-native. Someone will confuse it with Claude Platform on AWS, so say early that the latter is operated by Anthropic and billed through AWS Marketplace. If agents come up, point to Claude Managed Agents for Amazon Bedrock and move on.

*Minute 2: lay out the three paths.* Security requirements decide the choice. The Bedrock service role is the recommended one. Bearer tokens, which AWS names Amazon Bedrock API keys, rank last. The IAM assumed role is today's topic, because it is the path for identity federation.

*Minute 3: the trust policy.* This policy is where the administrator names the identity provider. Three kinds are supported: SAML, OIDC and AWS Identity Center.

*Minute 4: the permissions policy.* This policy settles which Claude models the role can use. It grants `bedrock-mantle:CreateInference` on the allowed model ARNs and on no others. Give an example: a support team's role lists only the ARN for Claude Haiku 4.5, and a research team's role lists the ARNs for Claude Opus 4.8 and Claude Sonnet 5.

*Minute 5: the limit.* A federated session lasts no more than 12 hours. Expect the question about services that need long-lived access, and answer that the Bedrock service role with AWS-managed keys is the most secure option for that.